# Reference: the 18 tools of the Sumsub integration for Claude

The Sumsub integration in the Claude marketplace lists 18 tools. Grouping them by what their names refer to makes the set easier to compare.

| Group | Tools | Count |
|---|---|---|
| Applicant lookup | `applicant_list`, `applicant_get`, `applicant_status_get`, `applicant_timeline_get`, `applicant_aml_case_get`, `applicant_fraud_network_list` | 6 |
| Creation | `applicant_create_individual`, `applicant_create_company`, `verification_link_create` | 3 |
| Transactions | `transaction_get`, `transaction_list` | 2 |
| Verification levels | `verification_level_list`, `verification_level_get` | 2 |
| Questionnaires | `questionnaire_list`, `questionnaire_get` | 2 |
| Others | `vasp_list`, `how_to_sumsub`, `feedback` | 3 |

Applicant lookup is the largest group. Beyond the general pair `applicant_list` and `applicant_get`, four of its names point to one aspect of an applicant: status, timeline, AML (anti-money laundering) case, and fraud network.

Only three names contain the word "create." Two of them concern applicants and are split by type, with one for an individual and one for a company. The third concerns a verification link. Since the two applicant creation tools share the `applicant_` prefix with the six lookup tools, eight of the 18 names begin with it.

A list-and-get pairing recurs four times, for applicants, transactions, verification levels and questionnaires. Counted by suffix, seven names end in `_get` and six end in `_list`. The two tools with none of "get," "list" or "create" in their names are `how_to_sumsub` and `feedback`.